**How many tools does the Otto Travel plugin for Claude list, and what's there beyond the search-and-book ones?**

Otto Travel, a business travel plugin, lists 17 tools in the Claude marketplace. Twelve belong to five groups: flights (`search_flights`, `query_flights`, `book_flight`), hotels (`search_hotels`, `get_hotel_rooms`, `book_hotel`), rental cars (`search_cars`, `book_car`), preferences (`read_preferences`, `write_preference`) and loyalty programs (`read_loyalty_programs`, `write_loyalty_program`). The other five are `get_bookings`, `get_booking_detail`, `cancel_booking`, `task_status` and `read_skill`. Three of those five have names that refer to bookings: two for getting them and one for cancelling.